Month-end is the crunch for a payroll software vendor, when its help assistant fields several times the usual questions. The company holds a commitment with Anthropic that it counts on for those days. An engineer scheduling the switch from Claude Opus 4.8 to Claude Fable 5.2 assumes that the arrangement will follow the traffic.

That commitment is Priority Tier, and support for it depends on the model. Claude Opus 4.8 supports Priority Tier, and Claude Fable 5.2 does not. Requests moved to `claude-fable-5-2` therefore fall outside it.

An organization with a Priority Tier commitment has to plan capacity separately for whatever it migrates. For the payroll vendor, that means working out how month-end volume will be served on Claude Fable 5.2, and checking its rate limits for that model, before production traffic moves.